**Q: I'm new to plugins. To connect Bird to Claude, I'll need to generate an API key and put it in a config file, correct?**

No. With the Bird plugin from the Claude marketplace, you sign in with Bird when you connect. Bird's listing says that because of this, there is no API key to paste and no secret sitting in a config file. The access Claude receives is limited to the permissions you already hold, so it gets nothing beyond what you have in Bird yourself. If you later want to withdraw that access, you can revoke the permissions from your Bird profile.